**I'm fairly new to this and have been poking around the Claude marketplace. Does the Vanta connector have anything for privacy work, like data subject requests or assessments?**

It does. The Vanta connector plugin's listing in the Claude marketplace includes seven privacy and data tools, and all seven names begin with "create":

```
createControllerProcessingActivity
createDataController
createDataInventoryCustomFields
createDataSubjectRequest
createPrivacyAssessment
createPrivacyAssessmentVersion
createProcessorCategoryOfProcessing
```

The two things you asked about map to `createDataSubjectRequest` and `createPrivacyAssessment`, and assessment versions have their own tool, `createPrivacyAssessmentVersion`. The remaining names refer to data controllers, controller processing activities, processor categories of processing and data inventory custom fields. Availability isn't uniform, because it follows the features enabled for the connected Vanta organization and the permissions of the user.